**Which values can `stop_reason.type` take on a Claude Managed Agents idle event?**

*Building a status badge for our dashboard. What does idle mean, and what are the cases?*

In Claude Managed Agents (beta), the session's event stream sends `session.status_idle` when the agent has stopped and is waiting for input. Idle alone doesn't give the cause, so base the badge on `stop_reason.type`, which has three values:

- `end_turn`: the agent finished its turn, or you interrupted it. Send a `user.message` when there is more work.
- `requires_action`: one or more tool calls need your answer, such as a custom tool call or a confirmation request. Answer each blocking call.
- `budget_reached`: the session's tracked list cost reached its budget. Change or remove the budget.